Marta runs Claude Managed Agents sessions in a self-hosted sandbox, and her worker process is written in Go. To see each claimed job in her tracing tool, she wraps the handling code in hand-written start and stop timers.

The Anthropic SDK's OpenTelemetry support already has a span for this unit of work. A span is one timed step in a trace, and this one is named `anthropic.environment.work`. It is emitted by the CLI (`ant`) and by the Anthropic SDK in Python, TypeScript, and Go, so Marta's Go worker is covered. The listed sources of the span are the CLI and those three SDK languages.

Once OpenTelemetry is set up with the SDK, Marta can search her traces for the name `anthropic.environment.work`. Its span kind is `INTERNAL`, so a filter that shows only `CLIENT` or `SERVER` spans would hide it.